Roughly 100,000 cached tokens, including a first model reply with its thinking, formed the setup behind two cost multiples: about 25 to 50 times for editing a system prompt and 20 to 40 times for changing top-level effort, each relative to making the change in a message. The figures come from Claude Sonnet 5.5, Claude Opus 5.5 and Claude Fable 5.1, called through the Messages API. Those conditions define Anthropic's comparison of cache-breaking and cache-preserving changes in the middle of a conversation.